# Token verifiers in the MCP Python SDK

An MCP (Model Context Protocol) server that uses OAuth acts as a resource server: it validates access tokens and issues none. In the MCP Python SDK, validation belongs to a subclass of `TokenVerifier` that implements one asynchronous method, `verify_token`. The method receives the bearer token as a string. It returns an `AccessToken` when the token is valid, and a return value of `None` makes the SDK answer with a `401` challenge.

A verifier for JWTs first has to find the authorization server's published signing keys. The constructor below downloads the metadata from `METADATA_URL` with HTTPX2, raises a `RuntimeError` if the advertised issuer differs from the configured `ISSUER`, and gives the `jwks_uri` value to PyJWT's key client.

```python
class JWTTokenVerifier(TokenVerifier):
    def __init__(self) -> None:
        metadata = httpx2.get(METADATA_URL).raise_for_status().json()
        if metadata["issuer"] != ISSUER:
            raise RuntimeError(f"Unexpected issuer: {metadata['issuer']}")
        self.jwks_client = jwt.PyJWKClient(metadata["jwks_uri"], timeout=5)
```

Verification takes two steps. `PyJWKClient` blocks while it fetches keys, so the key lookup goes through `asyncio.to_thread`, which keeps it off the event loop. `jwt.decode` then checks four things: signature, issuer, audience and lifetime. The expected audience, `MCP_SERVER_URL`, is the URL that clients connect to.

```python
    async def verify_token(self, token: str) -> AccessToken | None:
        try:
            signing_key = await asyncio.to_thread(
                self.jwks_client.get_signing_key_from_jwt, token
            )
            claims = jwt.decode(
                token,
                signing_key,
                algorithms=["RS256"],
                issuer=ISSUER,
                audience=MCP_SERVER_URL,
                leeway=30,
                options={"require": ["exp"]},
            )
        except jwt.PyJWKClientConnectionError:
            raise
        except jwt.PyJWTError:
            return None
```

The method goes on to build an `AccessToken` from `claims`. If your authorization server signs with an algorithm other than RS256, change `algorithms`; in Python, the published keys must then have an `alg` value.